**`args` field of the `Workflow` tool (TypeScript Agent SDK v0.3.149 and later)**

`args` is an input value that the workflow script sees as the global `args`. It accepts any JSON value, although the published typings render it as an object map. It serves parameterized named workflows, such as one that takes a research question or a list of file paths. Pass arrays and objects as actual JSON values, not as a JSON-encoded string.

```typescript
args?: unknown; // any JSON value; the published typings render this as an object map
```